**Keeping Claude Code current for Amazon Bedrock**

An animation studio is writing a setup checklist for new pipeline engineers. Their laptops come from a machine image built a while ago with Claude Code preinstalled, and the studio sends its Claude usage through AWS. The checklist's author wonders whether the version baked into the image will do. With Claude in Amazon Bedrock, which serves Claude through the Messages API on the AWS-managed `bedrock-mantle` endpoint, Claude Code should be on its latest version. One command upgrades it, so the checklist gets this step before an engineer's first session:

```bash
claude update
```

Engineers who installed Claude Code themselves earlier should run the same command before using it with Claude in Amazon Bedrock.